**`dispatcher.retentionDays` is retroactive and not a deadline**

`dispatcher.retentionDays` lets the dispatcher of self-hosted Claude Managed Agents on Kubernetes delete a session's `/workspace` volume after the sandbox has been stopped for that many days. The count includes days that passed before the value was set, so deletions can begin within about 5 minutes of applying it. In the other direction, the dispatcher can keep a volume beyond the limit. When a session's files must be removed, archive that session.